**One-turn system messages work for me on the Claude API, but the same messages sent through Amazon Bedrock InvokeModel get `clear_at` rejected as an extra input. What's missing?**

The beta opt-in. Turn-scoped system messages (`role: "system"` with `clear_at`) are in beta, and without the opt-in the error looks like this:

```text
messages.3.clear_at: Extra inputs are not permitted
```

On the Claude API, the value `mid-conversation-system-clear-at-2026-08-21` goes in the `anthropic-beta` header. With the InvokeModel API on Amazon Bedrock (`bedrock-runtime`), it goes in the `anthropic_beta` array of the request body instead:

```json
{ "anthropic_beta": ["mid-conversation-system-clear-at-2026-08-21"] }
```

On `bedrock-runtime`, mid-conversation system messages are available through InvokeModel only, not through Converse.